**File IDs in an Agent Skills response (Claude Messages API)**

A file ID is the handle that a Messages API response carries for each file an Agent Skill generates. Skills are packaged instructions and files that run through code execution, so a generated `.pptx` or `.xlsx` is written inside the execution container. Each generated file has its own ID, and the Files API downloads it by that ID:

```python
client.files.download(file_id)
```

The Python SDK call above corresponds to the HTTP request `GET /v1/files/{id}/content`.